A developer asks Claude Opus 5 to explain itself before calling a tool, yet the response opens directly with a `tool_use` block and contains no `thinking` block. That is the expected shape when the call is forced: Claude writes no lead-in text and skips thinking. According to Anthropic's testing, leaving out the explanation doesn't appear to lower performance. The cause is forced tool use, set in the Claude API through `tool_choice` with type `tool` or `any` on models that accept it.